**`user_profile.program_status_updated` depends on a working endpoint**

`user_profile.program_status_updated` reaches a platform only under certain delivery conditions. This Claude Platform webhook event reports possible changes to a customer's Enterprise Frontier Safeguards (EFS) status, and the platform gets no event for a change made before the webhook endpoint is registered, a change made while the endpoint is disabled, or a change whose last delivery retry fails. A scheduled check backs up the webhook for those cases. The status to check is `programs.efs` on the user profile that `GET /v1/user_profiles/{id}` returns.